**Claude Code told me "Your Zed keymap isn't a readable list of keybindings, so it was left unchanged." I figure it's choking on my // comments. Should I strip them all out?**

Comments aren't the cause. `/terminal-setup` allows both `//` comments and trailing commas when it parses Zed's `keymap.json` (versions before v2.1.247 couldn't parse them). This message means Claude Code read the file without trouble, but the contents still don't parse as an array of keybinding blocks. Look for a real syntax error and fix it, or, if the file's top-level value is something other than an array, turn it into one. After that, run `/terminal-setup` again. Your keymap wasn't modified by the failed attempt.